Public company valuation is a listed use for one component of Market Researcher, a plugin in the Claude marketplace. That component assembles operating metrics, valuation multiples and statistical benchmarking into a comparable company analysis in Excel/spreadsheet format, and the listing calls the resulting analyses "institutional-grade". Within the plugin, this work belongs to comps-analysis.